**So if I run the server chart's `helm upgrade` in the renewal window, every environment key gets refreshed, including the one I made for my own workers?**

No. In self-hosted Claude Managed Agents on Kubernetes, the Helm charts renew only their own environment key. A key that you created yourself for your own workers is left as it is and still expires after its 365 days.

Replace that key with the admin CLI, `cma-server-admin`, which sits at the top of the release archive. The sequence is to create a new key for the same environment with `mint-key`, move your workers to it through `ANTHROPIC_ENVIRONMENT_KEY`, and then revoke the old key with `revoke-key` after no worker uses it.